**Doesn't the SDK set the Managed Agents beta header for me?**

*Creating environments works without my passing any header, so I left it off when listing a session's files with `scope_id`. Surely `client.beta.files` covers it?*

It doesn't. The SDK does add `managed-agents-2026-04-01` automatically when you create an environment, but `client.beta.files` does not add it. Filtering the Files API list by `scope_id`, which restricts results to one Claude Managed Agents session, requires that beta header. Pass it explicitly, as in this TypeScript call:

```ts
client.beta.files.list({
  scope_id: session.id,
  betas: ["managed-agents-2026-04-01"],
})
```

For raw HTTP requests, send the header yourself alongside the `?scope_id=<session_id>` query parameter:

```
anthropic-beta: managed-agents-2026-04-01
```